Haiku 5.5 at low effort does not appear in the final multivariate test of the Claude latency optimization cookbook (November 2, 2026). It had scored 90.4% on the baseline loop, and the cookbook judged that too far below the 95% quality bar for a loop change such as prefetch or bigger pages to close the gap. The notebook's Python filters it out when loading results with its own `Sweep` helper, where `HAIKU` identifies Haiku 5.5.

```python
RACE = Sweep(
    "results/race.jsonl",
    Config,
    keep=lambda line: (line["model"], line["effort"]) != (HAIKU, "low"),
    stop=TIME_LIMIT,
)
```